`subStandards` is an array that appears in results from `find_standard_statement`, the Learning Commons Knowledge Graph tool for resolving academic standards. When a returned standard has children, they come back in this array. The `k12-lesson-differentiation` skill, from the GitHub repository anthropics/k12-teacher-skills, does not automatically prefer the parent or the child. It tells Claude to use whichever is most relevant to the user's request, either the standard itself or one of its sub-standards.